**Decision guide: matching a Claude rollout need to the November 2026 Rearview Roadmap Review**

Anthropic announced the webinar "Claude Rearview Roadmap Review: November 2026" for organizations planning how to roll out Claude. Its argument was that such a plan depends on knowing what has changed and what matters most, and that release notes cannot say which changes matter for a given organization. Anthropic also stated that Claude ships across chat, Cowork, Claude Code and the Claude Platform every month. The announced program addressed the following needs.

- **Deciding what to enable.** The webinar was to cover which recent launches were ready to turn on, together with the admin settings that come with them.
- **Catching up on changes in several areas.** Anthropic listed what changed across Claude apps, enterprise controls and the Claude Platform as a topic.
- **Seeing a launch in operation.** A full live demo was planned to show how a launch works end to end. The announcement promised this treatment for one launch.
- **Raising an organization's own question.** The format set aside 15 minutes for open Q&A.
- **Carrying out the setup.** Attendees were to learn where to find setup guides for everything the webinar covered.

The session was described as a look back, so each of these items concerned work that had already shipped.